# How to finish removing credentials when Claude Code reports leftovers

Claude Code sometimes reports that a credential it tried to revoke or remove may still exist. Match the message you see to one of these steps. They hold in the CLI, the Desktop app and cloud sessions, because all three wrap the same Claude Code CLI.

**1. Clear the config file.** The authentication error `Your account or API key may still be in the config file. Run claude auth logout.` is a warning that your account or API key might not be gone from the config file. Run the command it names:

```bash
claude auth logout
```

**2. Revoke MCP sign-ins by hand.** MCP is the Model Context Protocol. If you see `Couldn't revoke the MCP sign-in for`, or the plural form `Couldn't revoke <N> MCP sign-ins`, go to the service named in the message and revoke every sign-in there yourself.

**3. Revoke GitLab tokens by hand.** A message that begins `Couldn't finish removing your saved GitLab` also needs manual work. Revoke each token at the service that issued it.

**4. Expect Remote Control to end if the app signs out.** Remote Control depends on the sign-in of the app running the session. When that app signs out, you get `Remote Control stopped — the app running this session is signed out of Claude`. Switching that app to another account ends it too, with `Remote Control stopped — the app running this session is now signed in to a different Claude account`.

Step 1 is a command you run locally, while steps 2 and 3 are carried out at the outside service.